Summarizing a discussion, identifying its action items and pulling out its insights are tasks that can be done automatically after a meeting. The AI Meeting Assistant that handles them in one of Anthropic's Claude Platform case studies is Otter. According to that study, Otter does not rely on Claude alone for this work. It uses a combination of Claude and its own proprietary AI models.